Thread agents in a dynamic workflow run of Claude Managed Agents (beta) come in two kinds. A run executes a workflow that the session's agent writes, and each thread is an isolated event stream for one agent. The first kind is listed in `workflows.predefined_agents` and runs with its own configuration, exactly as a roster agent does when the coordinator delegates to it. The second kind is defined by the workflow itself: the workflow supplies its system prompt, and it runs on the model of the session agent.